An online auction house rewrites sellers' messy lot descriptions with Claude Haiku 4.5. Its developer plans a bake-off to see which stronger model gives the most useful direction, and needs the full field of candidates first.

The advisor tool (beta) supplies the mechanism: Haiku 4.5 acts as the executor, the request's top-level `model`, and consults the advisor named in the `advisor_20260301` tool's `model` field. A Claude Haiku 4.5 executor accepts 17 advisors:

- Claude Mythos 5.2, 5.1 and 5
- Claude Fable 5.2, 5.1 and 5
- Claude Opus 5.6, 5.5, 5, 4.8, 4.7 and 4.6
- Claude Sonnet 5.6, 5.5, 5 and 4.6
- Claude Haiku 5.5

An invalid pair returns a `400 invalid_request_error`. The field narrows on Claude Platform on AWS, which lists no Mythos models, and Covered Models such as Opus 5.6 require 30-day data retention unless the organization qualifies for zero retention with them.